# Decision Guide: Aligner, Reference and Skipped Steps in nf-core/rnaseq 3.22.2

The nextflow-development skill of the Bio-Research plugin, published in Anthropic's knowledge-work-plugins repository, documents the common parameters of nf-core/rnaseq 3.22.2. They answer four questions about a run.

**Which aligner should the run use?** Leaving `--aligner` unset gives `star_salmon`, the default. The two alternatives are `star_rsem` and `hisat2`.

**Is pseudo-alignment alone enough?** Two parameters bear on this choice. The `--pseudo_aligner` parameter has no default and is set to `salmon` for pseudo-alignment only. The `--skip_alignment` parameter, false by default, is likewise described as giving pseudo-alignment only.

**Should adapters be trimmed?** Adapter trimming is skipped only when `--skip_trimming` is turned on, because that parameter defaults to false.

**Where does the reference come from?** One route is a named genome. The `--genome` parameter has no default, and the values listed for it are `GRCh38`, `GRCh37`, `mm10` and `BDGP6`. The other route is a custom reference supplied as files:

```bash
--fasta /path/to/genome.fa \
--gtf /path/to/annotation.gtf \
--star_index /path/to/star/  # Optional, builds if absent
```

Here `--fasta` points to the genome FASTA file and `--gtf` to the annotation. The `--star_index` path, which points to an index already built for the STAR aligner, can be omitted, and the pipeline then builds one.

That index build is a step that can fail. When it does, the skill's reference suggests two remedies: raising the memory with `--max_memory '64.GB'`, or supplying a pre-built index through `--star_index`.